Every reply that comes back gets pasted straight into a case file by an insurance claims summarizer, unless the reply hit its length limit. That one check was written when the tool ran on Claude Haiku 3. Now that it is moving to Claude Haiku 5.5, the developer wants to avoid filing something that isn't a finished summary.

A Messages API response reports why generation ended in its `stop_reason` field. The existing check looks only for `max_tokens`. Code migrating from Claude Haiku 3 or Claude Haiku 3.5 to Claude Haiku 5.5 should handle two more values: `refusal` and `model_context_window_exceeded`.

The developer adds a branch for each. In this product, a response with `stop_reason: "refusal"` or `stop_reason: "model_context_window_exceeded"` goes to an adjuster's review queue instead of into the case file.